**Worked example: rolling out Salesforce in Claude to a sales team**

A company on a paid Claude plan, with access to the latest Sales Cloud enterprise edition, wants its sellers to use Salesforce in Claude. This plugin is in beta and requires Salesforce's approval. Three people carry the rollout, one for each step, and they work in a fixed order.

**Step 1 belongs to Priya, the Salesforce admin.** She fills out the access request form through AgentExchange. When the acceptance email arrives, she follows its link to a Salesforce help article and completes the setup instructions there.

**Step 2 belongs to Marcus, an Owner of the Claude organization.** He waits until Priya has finished, then finds Salesforce Marketplace and sets an installation preference for the groups that will use the plugin. Three choices are available: installed by default, available for install, and required. He picks installed by default for the sales group. His other job in this step is connecting the Salesforce MCP (Model Context Protocol) connector, using the credentials that Priya sends him after she turns on the Salesforce MCP server.

**Step 3 belongs to members such as Elena, an account executive.** With the first two steps complete, she can turn on the plugin. The credentials that Marcus saved do not sign her in. The first time she uses the plugin, she signs in to Salesforce with her own account, as each of her colleagues will.